Following an agent's work step by step takes a different mechanism depending on the Claude product. A team that builds on Managed Agents watches session events, because its agents are defined without a `thinking` field and therefore without any display option. A team that runs a tool loop on the Messages API can instead show Claude's notes between tool calls as a status line. That second route is the beta display setting for progress updates, `thinking.display` set to `"updates"`, and only the Messages API has it.